The procedure for giving an internal organization Enterprise Frontier Safeguards (EFS, in beta) has three ordered steps. An internal organization holds a platform company's staff use of Claude.

1. Create or link it in the Verification Portal. The link to the organization carrying customer traffic can't be undone.
2. If the portal says it copies zero data retention to the organization you create, wait until Legacy zero data retention (Legacy ZDR) is on there.
3. Set up EFS in a new workspace of the internal organization.